Codebase search, verification and doc writing can generate plenty of intermediate output of which only the conclusion is needed. When that is foreseeable, Anthropic suggests keeping the tool noise out of the main Claude Code session by delegating the step. The delegated work runs in a separate, fresh context window for as long as it takes, and the parent receives nothing but a synthesized final report. Claude sets this up through the Agent tool, and the agent it spawns is called a subagent.